Dynamic workflows in Claude Managed Agents (beta) let an agent start workflow runs for work with many pieces, and they should be left off for simple agents. On the `multiagent_20261001` type, omitting the setting at creation does not leave them off, because that type enables `workflows` by default. A simple agent of this type needs the explicit value:

```json
"workflows": {"type": "disabled"}
```